**How do I know I've hit the final page of Compliance API local sessions, and what order do they come in?**

You're done when `next_page` is `null`. Until then, take the `next_page` token from the response and send it as the `page` query parameter on your next call to `GET /v1/compliance/apps/sessions/local` (Claude Enterprise; it lists sessions run on users' machines). Paging moves forward only, and there is no `has_more` field to check.

Sessions arrive newest first by `created_at`, and ties are broken in a fixed server-side order. Each response holds at most `limit` results, which defaults to 100 and can be raised to 500.